**What do sales and IT teams actually do with Claude through Workato?**

Anthropic's case study on Workato, whose platform connects Claude to business systems, gives examples for both groups of Workato customers. Sales and revenue operations teams have Claude summarize account activity, update CRM records, and prepare quotes and proposals in real time. IT service management teams deploy Claude-powered agents that handle service tickets and carry out basic diagnostics before escalating to humans. The case study says the IT use significantly reduces response times. People stay part of that IT process, since the agents do the basic work first and then hand tickets on.